**Which Cowork monitoring field takes which value**

When a Team or Enterprise organization sets up OpenTelemetry export for Cowork, each value has its own field. A collector address like `https://collector.example.com` goes in **OTLP endpoint**. The choice between `http/json` and `http/protobuf` as transport is made in **OTLP protocol**. A collector credential like `Authorization=Bearer your-token` belongs in **OTLP headers**. Attributes to attach to exported events, like `deployment.environment=prod,team=platform`, go in **Resource attributes**. Extra content beyond metadata, for example **Tool inputs**, is chosen in **Content capture**, the optional field.